A customer-support tool should condense conversations early to keep the working context small, and its developer pencils in 30,000 tokens as the cutoff. For threshold compaction on the Messages API, that number is too low.

Threshold compaction is a beta feature that summarizes older context when input tokens reach a value called the trigger. Left unset, the trigger is 150,000 tokens. A custom value must be at least 50,000, so 50,000 is the earliest cutoff available. This Python SDK request on Claude Opus 5.6 uses that minimum:

```python
import anthropic

client = anthropic.Anthropic()
response = client.beta.messages.create(
    betas=["compact-2026-01-12"],
    model="claude-opus-5-6",
    max_tokens=16000,
    messages=[{"role": "user", "content": "My order is late"}],
    context_management={
        "edits": [
            {
                "type": "compact_20260112",
                "trigger": {"type": "input_tokens", "value": 50000},
            }
        ]
    },
)
```

Removing the `trigger` field returns the request to the 150,000-token default.